**Worked example: matching a Docker Compose MCP tunnel to its release**

An administrator takes over an MCP tunnel in Claude Enterprise that a colleague deployed with Docker Compose on a Linux host. She needs to know which release of the tunnel stack is running. Releases are named by Helm chart version, but this tunnel was not installed with `helm`, so she identifies it by the image digests in the `.env` file of the deployment directory.

The file holds digests for two images. She compares the first with the proxy image of release 3.0.0, `tunnel-gateway` at `v1.0.0`, whose published digest is:

```
sha256:c146ff0fe686494319ef97252d598165e0ae04f75ab0be15b1639bb4db176593
```

It matches. The second she checks against the tunnel client image of the same release, `tunnel-client` at `v0.4.9`:

```
sha256:c2c8d7e0b49f5cd892d76e9912d87a7c543d929425637d7d2fa7a57d1444f94b
```

That one matches too, so the deployment is release 3.0.0. Neither image is versioned 3.0.0 itself. The release number belongs to the third component, the Helm chart `tunnel` at version `3.0.0`, and the two images are listed under it with their own versions.

She notices that she has found no separate digest for the setup component. Release 3.0.0 lists no dedicated setup image, because the proxy image `tunnel-gateway` also runs the setup component. The `tunnel-gateway` digest she already checked covers both jobs.

Her last question is about hardware, since the team may replace the Linux host with an Arm machine. The 3.0.0 images are for `linux/amd64` and `linux/arm64`, so both architectures are covered by this release.